A Console Admin API key is the credential for calling the Claude Code Analytics API, which reports daily Claude Code productivity metrics for Claude Platform organizations. Keys of this type have the form `sk-ant-admin01-...`. An organization admin creates one in the Claude Console, on the Admin keys page at platform.claude.com/keys/admin-keys.